**Peak tokens per minute** is part of the **Request higher limits** form that organizations on Claude Models on Google Cloud (Anthropic managed) fill out in the Claude Console. It takes peak **Input** and **Output** token counts, not daily totals. Tokens read from the cache should be excluded from **Input**, since for most models they don't count toward input-token limits. The values apply to each model selected in the form. If one model needs different values, write them in **What are you building, and why do you need higher limits?**.